# How to dry-run the daily-brief agent

The daily-brief quickstart (anthropics/claude-quickstarts) is a Claude Managed Agents scheduled deployment that posts a morning brief to Slack. A dry run lets you see the brief without posting it, and it takes a one-word change in `agents/daily-brief/deployment.md`.

**1. Find the `resources` list.** The deployment attaches its memory stores here. Every entry has three keys: `path` points to the store's YAML file, `access` is either `read_only` or `read_write`, and `instructions` tells the agent what the store is for.

**2. Locate the state store.** This is the entry for `./memory_store_state.yaml`. It ships with write access, and it holds the agent's bookmarks, ledger, notes, proposals and run records. A bookmark exists for each source so that a late or skipped run loses nothing, and the ledger keeps yesterday's items from being repeated.

```yaml
  - path: ./memory_store_state.yaml
    access: read_write
    instructions: Your state. Bookmarks, ledger, notes, proposals, and run records.
```

**3. Change the access level.**

```yaml
  - path: ./memory_store_state.yaml
    access: read_only
    instructions: Your state. Bookmarks, ledger, notes, proposals, and run records.
```

With the state store read-only, the agent posts nothing and prints the brief instead.

**4. Leave the opening message alone.** The run still begins with the body of `deployment.md`, which asks the agent to write today's brief, to follow its run steps in order, and to use the title "Daily brief, <weekday> <month> <day>".

**5. Restore the setting.** Put `access: read_write` back on the state store to return to the shipped configuration.